`/new-sdk-app`, a command in the Agent SDK Development Plugin (anthropics/claude-plugins-official), gives Claude the rule "ALWAYS USE LATEST VERSIONS" when it sets up a Claude Agent SDK application. Before installing any packages, Claude is to check for the latest versions with WebSearch or by looking at npm/PyPI directly. After installation, it is to verify the installed version and inform the user. The command also directs Claude to the official documentation for version-specific requirements, such as the Node.js version or the Python version.